Scaffolding a serverless project with SAM CLI or CDK, designing an event-driven architecture, deploying across several environments and setting up a CI/CD (continuous integration and delivery) pipeline are all tasks that one Claude plugin lists as supported. A developer looking for it in the Claude plugin marketplace will find it under the name AWS Serverless.